`web_search` and `web_fetch` respond differently in Claude Managed Agents when a host falls outside the tool's own domain list, meaning its `allowed_domains` or `blocked_domains` setting. `web_search` silently omits those results. `web_fetch` returns an error result to the agent: the `agent.tool_result` event has `is_error: true`, and its content names `url_not_allowed`. A filtered fetch is therefore visible as an error, while a filtered search shows up only as results that are absent.